Which model answers, what system prompt it follows, and which tools and MCP servers it can reach are all decided by the agent that a Claude Managed Agents (beta) session references. The reference travels in the create request. A plain ID string selects the newest version of the agent. Holding a session to one specific version takes an object whose `type` is `"agent"`. Adjusting some of those settings for a single session takes an object whose `type` is `"agent_with_overrides"`. All three are values of the same `agent` parameter.